Sensitivity label blocking (beta, Claude Enterprise plans) limits file operations in the Microsoft 365 connector. If Claude opens or downloads a file with a blocked Microsoft Purview label, or one whose label can't be determined, such as a password-protected file, it receives a notice instead of the content. Renaming, moving, copying, or deleting such a file is refused. Replacing content follows a broader rule: the connector refuses it whenever Microsoft reports any label on the file, since replacement could remove the label.